**The prefixes `wrkspc_`, `ekey_` and `uprof_` in a Claude API Workspace object**

The values `wrkspc_01AbCdEfGhJkLmNpQrStUvWx`, `ekey_01SDCCSbTxrXDpWc1phhtcfK` and `uprof_01SDCCSbTxrXDpWc1phhtcfK` belong to the fields `id`, `external_key_id` and `user_profile_id`, in that order. Next to them in the same JSON body sit `archived_at`, `compartment_id`, `created_at`, `data_residency`, `display_color`, `name`, `tags` and `type`. Together these fields make up the example Workspace object that the Claude API's Archive Workspace endpoint (`POST /v1/organizations/workspaces/{workspace_id}/archive`) returns.